# Code review: a handler for Claude's text editor tool (Python)

The code below executes commands from the Claude API text editor tool, `str_replace_based_edit_tool`. It receives the `input` dictionary of a `tool_use` block.

```python
def run(inp):
    path = inp["path"]
    if inp["command"] == "view":
        return open(path).read()
    if inp["command"] == "str_replace":
        text = open(path).read().replace(inp["old_str"], inp["new_str"])
        open(path, "w").write(text)
    if inp["command"] == "insert":
        lines = open(path).readlines()
        lines.insert(inp["insert_line"] - 1, inp["insert_text"])
        open(path, "w").writelines(lines)
```

**Reading `path` first is sound.** Every command includes it, and `command` is the right field to branch on.

**One command is missing.** The tool has four: `view`, `str_replace`, `create` and `insert`. Add a `create` branch that writes `inp["file_text"]` to a new file at `path`, for instance when Claude produces `test_primes.py`.

**`view` assumes a file.** The path can also be a directory such as `src/`, in which case the handler should list what it contains.

**`view_range` is ignored.** This optional pair of integers gives a start line and an end line, 1-indexed, where an end of -1 stands for the end of the file. Apply it in the file branch alone:

```python
lines = open(path).read().split("\n")
start, end = inp.get("view_range", [1, -1])
selected = lines[start - 1:] if end == -1 else lines[start - 1:end]
```

**The `insert` offset is wrong.** The field names are right: `insert_line` for the position and `insert_text` for the content. The text belongs after line `insert_line`, though, so the subtraction has to go. With `lines.insert(inp["insert_line"], inp["insert_text"])`, a value of 0 puts the text at the beginning of the file, which is where a module docstring would be added.